**Version and beta headers for polling environment work: what values?**

Poll for Work (`GET /v1/environments/{environment_id}/work/poll`) is a beta endpoint of the Claude API that long polls the work queue of a self-hosted sandbox environment. It accepts two optional headers for this: `anthropic-version`, a string, and `anthropic-beta`, an array of beta names. Anthropic's example requests set them as follows:

```bash
-H 'anthropic-version: 2026-10-21' \
-H 'anthropic-beta: managed-agents-2026-04-01'
```

The same pair appears in the examples for `api.anthropic.com`, for Claude Platform on AWS, and for Google Cloud (Anthropic managed). These headers matter mainly for manual calls, since the environment worker in the SDKs and CLI polls the endpoint automatically.